Nate Parrott, the Anthropic product designer who built Claude Design, argues that as models get better at building production software, the work that matters most moves earlier in the process: having good ideas, getting everyone aligned, and collecting feedback while an idea is still early. He uses Claude Design every day for what he calls bread-and-butter design work, such as wireframing early ideas or generating 15 versions of a flow to collect feedback from colleagues.